Retrieving a file that Claude generated during code execution starts with its ID, which a Go program can then pass to `client.Files.Download`. The Anthropic Go SDK reports one `FileID` per written file in the tool's result. Those entries sit two levels down in a `BashCodeExecutionToolResultBlock`, at `b.Content.Content`, to be read after `b.Content.Type` is confirmed as `"bash_code_execution_result"`.

```go
for _, output := range b.Content.Content {
    file, err := client.Files.Download(ctx, output.FileID, anthropic.FileDownloadParams{})
    if err != nil {
        log.Fatal(err)
    }
    // read file.Body; file is an *http.Response
    file.Body.Close()
}
```